Anthropic's Claude Opus guide "Using LLMs to secure source code" (May 27, 2026) offers three prompting tips for vulnerability discovery. First, provide the goal and context, meaning the "why" and "what," and leave how to scan to the model. Second, try asking for a specific vulnerability class, describing what it does and where it tends to live. Third, define the output as a structured report with fields such as rationale, finding, impact, and severity, ordered so the model's reasoning builds on each field, and include an escape hatch for exiting early on weak findings.